**No HIPAA option for a school or district in Claude settings**

A school or district administrator may open Organization settings > Data and privacy in Claude and find nothing about HIPAA. This is expected for one type of organization, where student data is governed by the K-12 Data Processing Agreement and the K-12 Terms of Service and the protections are FERPA-configured. HIPAA configuration isn't offered to that type, which is the Claude for Teachers school or district organization.